**What an estimator has not approved by saying yes**

When a customer issues a later drawing revision, an earlier confirmation of the estimating model does not extend to it. The same confirmation approves no hours, because hours come after it, and it does not sign off on a cost-down idea. What the estimator agreed to is limited to the items that were on screen: the model, the tolerances as read, the datums and the operation list. These limits define a Gate 3 yes in the Claude for Manufacturing plugin's `rfq-to-quote` skill.